**One embedding from heading, text and summary**

Three pieces of a document chunk (its heading, its original content and a summary written by Claude) can be merged into a single text so that one embedding represents all of them. Voyage AI's API computes that embedding, and the complete chunk record, with its summary, is kept as metadata beside it. Anthropic's Claude Cookbook guide to retrieval augmented generation, published July 2, 2024, implements this in its summary-indexed vector database, the Python class `SummaryIndexedVectorDB`.